Run with the `--debug` flag, `ant beta:agents list` reveals the HTTP call behind the command. The first line of the printed request gives the method `GET`, the path `/v1/agents` and the protocol `HTTP/1.1`. The second line names the host, `api.anthropic.com`. Agents are in beta in the Claude API, and the `ant` CLI prints this trace to stderr.

```text
GET /v1/agents HTTP/1.1
Host: api.anthropic.com
```